**`code`, `state` and `iss` in the MCP authorization redirect**

`code`, `state` and `iss` are the values in the redirect that the authorization server sends back to a Model Context Protocol (MCP, version 2026-07-28) client after the user logs in and consents. The redirect carries the authorization `code` and the `state`; it also carries `iss`, the issuer value, if the authorization server supports RFC 9207. The client should discard a response whose `state` is missing or different from the value it sent. This applies to the OAuth flow for HTTP-based transports.